Scores for a Claude-powered parking ticket appeal drafter are plainly in the results file, as `tone` and `accuracy` fields beside an overall `"grade": true`. The report still shows a dash wherever a score should be.

This happens in evals using the `/claude-api build-eval` layout when several metrics are declared in `_state.json` but a `results.jsonl` row holds a bare bool or number in `grade`. The report's adapter, which loads per-case scores, reads them from `grade` and nowhere else, so neighbouring fields are never consulted.

With more than one metric, `grade` must be a `{metric_id: number}` dict. The two scores move inside it, keyed by the declared ids:

```json
{"grade": {"tone": 1.0, "accuracy": 0.0}}
```

The runner should populate every declared id on every case.